**Porting a tool runner iteration limit between SDK languages**

When Claude tool-use code moves from one Anthropic SDK to another, the limit on how many times the beta tool runner loops keeps its meaning but may change its spelling. A Go program uses the capitalized `MaxIterations`. Java code calls `.maxIterations()`. Both PHP and C# use the camel-case `maxIterations`. Each of these is a form of `max_iterations`, the setting's general name. It is optional in the runner, and leaving it unset means the loop goes on until Claude sends a message with no tool use or your code breaks out.